**Q: Is it fine to paste my GitHub-style tokens and MCP logins into the system prompt of a Claude Managed Agents agent? It's the quickest thing I can think of.**

Put them in a Vault instead. Vaults are the credential store in Claude Managed Agents (beta), intended for secrets such as MCP server authentication and the API keys that CLIs or SDKs need. Every credential in a vault has one of three types:

- `mcp_oauth`
- `static_bearer`
- `environment_variable`

The `environment_variable` type covers an API or CLI that is not an MCP server, and its secret is substituted at egress. Vault calls in the SDK go through `client.beta.vaults.*`, which sets the `managed-agents-2026-04-01` beta header automatically.